Mei is learning a new codebase with Claude Code in VS Code. Whenever Claude gives a good explanation, she copies it into a scratch file so she won't have to scroll back through a long conversation. She also gets annoyed when she opens an empty window and can't find a quick way to start Claude.

Two changes in Claude Code 2.1.286, released September 30, 2026, address both habits in the VS Code extension. The release added bookmarks: Mei can save Claude's responses and keep them visible in a Bookmarks side panel, which replaces her scratch file.

The release also changed the "✻ Claude Code" status bar item so that it appears in every window. Mei can use it to open Claude even when no file is open.